A build machine at a cinema-listings site was set up long ago and rarely touched. Lately its sync of Claude Managed Agents files refuses the morning showtimes job, even though every teammate confirms leaving that job alone.

The installed version of the `ant` CLI is the first thing to check. Some releases before 2.18.0 read the `async_tools` field in a deployment's response as an edit, so `ant apply` refuses a deployment that nobody changed. Upgrading to 2.18.0 or later is the remedy:

```sh
ant --version
curl -fsSL https://platform.claude.com/install/ant.sh | sh   # run again to upgrade
```

That install script works on Linux, WSL and macOS. A refusal can still happen after the upgrade for a separate reason: from 2.18.0, `ant apply` refuses a deployment that was paused or unpaused since its last apply.